**Which model a local Claude Desktop scheduled task starts on**

When an organization's default model overrides user selection, a local scheduled task in Claude Desktop can begin on either of two models. On v5.9827.0 or later, a run triggered by the schedule or by **Run now** uses the model that administrators put in the managed `model` key. On earlier versions, or when the user has no access to that model, the run falls to the organization default, provided the user can select that one. These rules concern tasks whose model setting was left on **Default**.